`run_log.txt` is the log that the simulation-building agent must deliver in the Clinical Trial Forecast skill (anthropics/life-sciences). The skill's simulation brief gives it three kinds of content. It shows what the agent ran, in order, with the outputs. It lists the implementation choices, which include the interpretations picked where the parameter sheet `params.json` was ambiguous. It also holds the two-seed reproducibility check.